Noor designs and maintains a museum's website. She would like Claude to work on the site folder on her computer, and she would rather not open a command line to arrange it.

The Claude desktop app can connect the folder for Projects in Claude Code, a public beta on Pro, Max, Ultra, Team, and Enterprise plans. Project tasks run as threads, and Remote Control lets a thread run in a folder on her machine. With Claude Code v2.1.302 or later on that computer, she does two things:

1. Set the Remote Control dropdown to **Continue and start new sessions** or **Only start new sessions**.
2. Add the site folder to the **Folders** list in the app's settings.

Threads can run on the computer while the app is open. If the dropdown isn't there, she has to connect from a terminal instead. Team and Enterprise plans also need an Owner to turn Remote Control on.